**Test plan: checking retry decisions for Delete project in Python**

Retry logic is easier to verify when the decision is separated from the HTTP call. The Python function below decides what to do after a call to the Compliance API's Delete project endpoint (Claude Enterprise only) for a project in the new projects experience. It takes the status code, or `None` for a timeout, and the response headers with lowercase names.

```python
def next_action(status, headers):
    if status == 200:
        return "done"
    if headers.get("x-should-retry") == "false":
        return "stop"
    if status is None or 500 <= status <= 599:
        return "retry_with_backoff"
    if status == 429:
        return "wait_retry_after"
    return "not_a_retry_case"


assert next_action(503, {"x-should-retry": "false"}) == "stop"
assert next_action(429, {"x-should-retry": "false"}) == "stop"
assert next_action(None, {}) == "retry_with_backoff"
assert next_action(503, {}) == "retry_with_backoff"
assert next_action(429, {"retry-after": "30"}) == "wait_retry_after"
```

The branches follow the platform's rules, where the first match applies: the header, then timeouts and 5xx responses, then 429.

The first two assertions guard that order. A response with `x-should-retry: false` must not be repeated, whether its status is 503 or 429. Moving the header check lower would break both tests.

Assertions three and four cover a timeout and a 5xx response without the header. Each calls for another attempt with backoff, that is, longer pauses between tries.

In the last case, the caller pauses for no less than the `retry-after` value, 30 seconds here, before trying again. Repeated 429 responses call for backing off.

One behavior needs a test in the calling code: a failure must not be logged as "unchanged." Projects with many sessions can take several calls, and a 429 or a 503 with no error code can follow the deletion of some sessions, which stay deleted.